**Q: My understanding is that the Databricks plugin for Claude has a skill for Databricks' own built-in AI Functions, things like classifying or translating text. Have I got that right?**

That's correct. The skill is `databricks-ai-functions`, and it is for using the AI Functions built into Databricks. Classification and translation are both there, as `ai_classify` and `ai_translate`. The functions named in the skill's description also include `ai_extract`, `ai_summarize`, `ai_mask`, `ai_fix_grammar`, `ai_gen`, `ai_analyze_sentiment`, `ai_similarity`, `ai_parse_document` and `ai_prep_search`. All of them share the `ai_` prefix. These are Databricks functions, and the skill in the Databricks plugin is what covers their use from Claude.